Some qualities of a jewelry shop's agent are hard to check in code, such as whether it stayed within the shopper's budget and explained a trade-off. A data scientist plans to send a model one prompt covering everything, but several conversations are too long to fit.

In the `commerce-evals` skill of the commerce-builder Claude Code plugin (anthropics/commerce-agents), a case's `rubric` goes to a judge, with one judge call per dimension. The skill's example dimensions are budget respected, no invented availability, and trade-off stated. Each call returns structured output with a verdict and a reason. The transcript is passed as quoted material, including tool results and component payloads.

When a transcript exceeds the judge's window, it is truncated from the start so that the graded turn survives, and the truncation is recorded on the outcome.